An office manager at an architecture firm is asked by the partners how much the staff actually use Zoom. She wants numbers on meetings, minutes and attendance, and the developer helping her needs to know where such data lives in Zoom's programming interface.

He looks in the partner-built Zoom plugin for Claude, kept in the GitHub repository anthropics/knowledge-work-plugins. Its rest-api skill includes a Reports reference at `skills/rest-api/references/reports.md`. That file documents the Zoom REST API endpoints for accessing meeting statistics, usage reports and analytics data.

It fits her question because it lists five reports: daily usage, meeting participants, meeting details, webinar participants, and active/inactive hosts. It also shows example responses for daily usage and meeting participants, names the required scope, and links to Zoom's API reference at https://developers.zoom.us/docs/api/rest/reference/zoom-api/methods/#tag/Reports.